Five Claude model families accept `search_result` blocks, the content type that makes developer documents citable.

- Opus: claude-opus-5-6, claude-opus-5-5, claude-opus-5, claude-opus-4-8, claude-opus-4-7, claude-opus-4-6, claude-opus-4-5-20251101
- Sonnet: claude-sonnet-5-6, claude-sonnet-5-5, claude-sonnet-5, claude-sonnet-4-6
- Haiku: claude-haiku-5-5, claude-haiku-4-5-20251001
- Fable: claude-fable-5-2, claude-fable-5-1, claude-fable-5
- Mythos: claude-mythos-5-2, claude-mythos-5-1, claude-mythos-5, claude-mythos-preview

The model ID goes in the `model` parameter of a Messages API request that includes the blocks.